**I built a custom skill and a few projects in our Claude Enterprise org. Our sister division has its own org, but we're the same company, so they can open my stuff, right?**

No. Claude Enterprise organizations don't share content, even when the same company runs both. An organization is the boundary around members, groups, settings, and data, so projects, conversations, artifacts, and custom skills made in yours aren't reachable from your sister division's. Organization settings behave the same way: what your admins configure doesn't apply in the other organization.

One qualification applies to very large deployments. They can run a linked parent/child organization structure, which softens parts of this separation. Outside that structure, expect each organization's content and settings to stay inside it.